`ZOOM_CLIENT_ID`, `ZOOM_CLIENT_SECRET`, `ZOOM_BOT_JID`, `ZOOM_VERIFICATION_TOKEN` and `ZOOM_ACCOUNT_ID` are the five Team Chat environment variables listed in the Zoom plugin's "AI-Powered Team Chat Bot with LLM Integration" use case, part of the anthropics/knowledge-work-plugins GitHub repository. They come from the zoom-team-chat skill, the primary skill for the bot's chatbot functionality, and each one appears with an empty value.

```bash
# Team Chat (from zoom-team-chat skill)
ZOOM_CLIENT_ID=
ZOOM_CLIENT_SECRET=
ZOOM_BOT_JID=
ZOOM_VERIFICATION_TOKEN=
ZOOM_ACCOUNT_ID=
```